**If I adopt the `ant` CLI for Managed Agents, what is left for my Java code to do?**

Sessions are left to it. The recommended Managed Agents setup divides the work into two planes:

- The control plane means creating and updating agents and environments. The Anthropic CLI, `ant`, owns it: you keep the definitions as version-controlled files and sync them with `ant apply`.
- The data plane means working with sessions. Your application owns it, calling `client.beta().sessions().create` in the Anthropic Java SDK's beta namespace with the stored agent ID.

So a change to the agent's system prompt is a file edit followed by `ant apply`, whereas starting a run for a user is a session call from your Java service.